A customer of a fleet-telematics company asks, before renewing, how long the model behind the product's fault summaries will stay available. The developer has been replying with guesses based on how often new models appear.

For Claude Mythos 5.1 there are published dates to quote. Its release date was September 1, 2026, and Anthropic will retire it no sooner than September 1, 2027. That second date is the earliest possible retirement, not an announced shutdown day, so the reply should say "not before" rather than "on".

The model's status is Active (verification required). It is in service, but only organizations verified through Anthropic's verification programs can use it, so the developer's answer assumes the company holds that verification.